**Does the Claude for Financial Advisors repo say anything about who's welcome to take part?**

Yes. Claude for Financial Advisors is an Anthropic plugin of workflows for financial advisors using Claude Cowork, kept in the GitHub repository anthropics/claude-for-financial-advisors. Its Code of Conduct opens with a commitment to provide "a welcoming and respectful environment for everyone who participates in this project." The commitment holds regardless of a person's age, body size, disability, ethnicity, gender identity and expression, level of experience, nationality, personal appearance, race, religion, or sexual identity and orientation. Because level of experience is on that list, a beginner is covered by the same commitment as a veteran.